Without a working security search, holdings can't be keyed to the analytics platform, which leaves nothing to save. Asking the advisor for permission, even conditionally on the search recovering, is therefore ruled out. The review goes on as it would after a rejected write, and the advisor hears in Step 6's close that the failed search is why the analytics are missing from this review. Claude follows this path under portfolio-rebalance-review, a skill in Anthropic's Claude for Financial Advisors plugin.